**Where do I get Anthropic's command-line tool for Claude Platform? I searched GitHub for a repo called "ant" and came up empty.**

The command is named `ant`, but the GitHub repository is `anthropics/anthropic-cli`, and that is where its releases are published: `https://github.com/anthropics/anthropic-cli/releases`. To install the tool, run this one line, which downloads the install script from platform.claude.com and pipes it to `sh`:

```bash
curl -fsSL https://platform.claude.com/install/ant.sh | sh
```

With `ant` installed, you can send a Messages API request from the terminal with `ant messages create`. You can also get an access token for raw HTTP calls to the Claude API with `ant auth print-credentials --access-token`.